Aggregate metrics from a skill benchmark can hide patterns that appear only when the individual runs are read. Bringing those patterns to the user is the purpose of a set of freeform notes on skill performance, written after a review of every run result. One sample note reads "All 3 without-skill runs for eval 1 produced empty output". The agent that writes such notes is the skill-creator plugin's analyzer, defined in `agents/analyzer.md`, when it operates in benchmark mode.